Cogent is the company featured in a customer story on Anthropic's cybersecurity solutions page. The story's headline reads "Cogent resolves security threats 97% faster with Claude." Anthropic places the story just after its description of Claude running threat modeling, discovery, verification, triage, and patching as one continuous loop on a codebase. The 97% figure is the customer story's own claim about how quickly Cogent resolves security threats.